**Fable and Mythos agents with tool approval**

*Curious whether I can build on Fable or Mythos and still gate tool calls. Which versions are OK, and is the Mythos preview included?*

You can, and the preview is included. Claude Managed Agents permission policies (beta, header `managed-agents-2026-04-01`) decide whether a tool call runs unchecked, waits for your approval, or is evaluated by the server. Seven Fable and Mythos models support them. The three Fable models are `claude-fable-5-2`, `claude-fable-5-1` and `claude-fable-5`. The four Mythos models are `claude-mythos-5-2`, `claude-mythos-5-1`, `claude-mythos-5` and `claude-mythos-preview`. Set one of these IDs as the agent's `model`, and put the policies in the agent's `tools` configuration.